**Limiting a hook to certain tools**

When a Claude Agent SDK hook should fire only for Write and Edit tool calls and not for other tools, give it the pattern `"Write|Edit"`. The SDK compares this pattern with the target of the event, for example the tool name. Such a pattern is called a matcher, and including one is optional. A Python registration, with `protect_env_files` as your callback function, looks like this:

```python
hooks={
    "PreToolUse": [HookMatcher(matcher="Write|Edit", hooks=[protect_env_files])]
}
```